Someone who wants a quote from a local service professional can ask for one by picking a service and then responding to questions about the project. That quote request is a feature of the Yelp plugin, which is listed in the Claude marketplace and can be added to Claude. The listing words it this way: "For service pros, you can request a quote by choosing a service and answering project questions."